**Who signed it, and for whom: two claims in one checkpoint**

Every checkpoint of the Access Transparency transparency log (beta) answers two separate questions. `GET /v1/compliance/transparency_log/checkpoint` on the Compliance API returns the latest one as a C2SP signed note in `text/plain`. Its body has the origin, the tree size in decimal and the base64 root hash, each on its own line. A blank line follows, and then one line for each signing key, written as an em dash (U+2014), the origin and a base64 value.

*Who signed it?* The decoded base64 value has two parts. Its first 4 bytes select an entry of the verifier key set by `key_hash`, and what remains is the signature. That signature is checked over the note body: all bytes ahead of the blank line, the trailing newline included. When it is valid and the key appears among Anthropic's published key fingerprints, the checkpoint came from Anthropic's transparency log service.

*For whom?* The key does not answer this. A key's `fingerprint` is the SHA-256 of its DER `SubjectPublicKeyInfo`, written as 64 lowercase hex digits, and `key_hash` is the first 4 bytes of that value, 8 lowercase hex digits. Only key bytes go into it, so it stays the same whatever the origin is. This differs from the key ID that the base signed-note format defines for Ed25519 keys, which depends on the name. `key_hash` is a selector and not an identity.

The binding to an organization is the origin line inside the signed body. A verifier builds the expected string, `axt.anthropic.com/<organization UUID>`, from the UUID shown on the Organization page of the Claude Console, and compares the two. The `origin` field in the response of `GET /v1/compliance/transparency_log/keys` is informational and is not the value to compare against.